An analyst at a market research firm moved her report-writing agent to a model with a 1M-token context window on the Claude API. The rejected requests stopped, yet the final reports now seem thin on details from the first files the agent opened.

The symptom matches context rot: as the number of tokens in the context window grows, accurate recall of information from that context decreases. On a 1M-token window, a long-running agent without context management keeps running, and early documents remain technically present. They sit buried under everything read since, so recall of their details degrades, and the quality of the final synthesis depends on that weakened recall.

A bigger window changed how her failure surfaced without removing it. She can shrink the working set with compaction, which summarizes the conversation, or with tool-result clearing, which drops old, re-fetchable results while keeping the record that each call happened.